`IZoomSDKRendererDelegate` is the interface that a Zoom Meeting SDK for Linux application implements to receive raw video. The example in the Zoom plugin for Claude overrides three methods. After joining the meeting, it creates a renderer, chooses a resolution and subscribes to a user's video.

```cpp
#include "rawdata/rawdata_renderer_interface.h"
#include "rawdata/zoom_rawdata_api.h"

class ZoomSDKRenderer : public IZoomSDKRendererDelegate {
public:
    void onRawDataFrameReceived(YUVRawDataI420* data) override { /* handle frame */ }
    void onRawDataStatusChanged(RawDataStatus status) override {}
    void onRendererBeDestroyed() override {}
};

IZoomSDKRenderer* videoHelper;
ZoomSDKRenderer* videoSource = new ZoomSDKRenderer();

createRenderer(&videoHelper, videoSource);
videoHelper->setRawDataResolution(ZoomSDKResolution_720P);
videoHelper->subscribe(userID, RAW_DATA_TYPE_VIDEO);
```